Quantium, the Australian AI and data analytics company, rolled Claude Enterprise out to all of its 1,200 employees, according to Justin Spratt, its Executive, AI Partnerships. Speaking in a Q&A with Anthropic, Spratt put weekly usage at 91%. Anthropic's headline figures for the story give the count as 1,200+ Claude Enterprise users across Quantium and describe the 91% weekly usage as spanning the company's global workforce.